**Q: `ant` CLI plus `bedrock-mantle`: yes or no?**

No. The `ant` command-line tool doesn't sign requests for `bedrock-mantle`, the endpoint where Claude in Amazon Bedrock serves the Messages API at `/anthropic/v1/messages`. Call that endpoint with cURL or with the client SDK. From a terminal, cURL handles the signing through an option like `--aws-sigv4 "aws:amz:us-east-1:bedrock-mantle"` (for `us-east-1`). In application code, use the Bedrock client for your language, for example `AnthropicBedrockMantle` in Python or TypeScript.

The limitation applies to that one endpoint. Amazon Bedrock's other endpoint, `bedrock-runtime`, which hosts the `InvokeModel` and `Converse` APIs, can be called from the CLI.